Claude models numbered 4.6 or lower, including `global.anthropic.claude-opus-4-6-v1`, don't support API version `2026-10-21` on Amazon Bedrock, and requests that send it can return a 400 error. A Rust program calling these models on the `bedrock-runtime` endpoint has to name the version `bedrock-2023-05-31`. With the Anthropic Rust SDK, that value goes in the `anthropic-version` header by way of the client builder's `default_header` method.

```rust
use anthropic::platforms::bedrock;
// ...
let client = bedrock::ClientBuilder::from_env()
    .region("us-west-2")
    // Required for models numbered 4.6 or lower
    .default_header("anthropic-version", "bedrock-2023-05-31")
    .build()?;
```